Before a valuation goes to his investment committee, a portfolio manager at a family office wants assurance that the raw inputs were tested and not simply copied in. He remembers the target buying back stock last quarter.

Anthropic's financial-services repository on GitHub covers this in its `dcf-model` skill, which sits in the model-builder plugin and produces discounted cash flow (DCF) models. Its validation checklist has Claude make five checks. It verifies net debt versus net cash, which the skill calls critical for valuation. It confirms diluted shares outstanding, looking for recent buybacks or issuances, which covers the manager's concern. It validates that historical margins are consistent with the business model. It cross-checks revenue growth rates against industry benchmarks. Finally, it verifies that the tax rate is reasonable, typically 21-28%.